**Design note: dividing the work between the MCP Ruby SDK and your server code**

A Model Context Protocol (MCP) server written in Ruby leaves some jobs to the SDK and keeps others. The weather server from the Ruby tutorial illustrates where the line falls.

*Checking arguments is the SDK's job.* The forecast tool declares its limits once:

```ruby
latitude: {
  type: "number",
  minimum: -90,
  maximum: 90,
  description: "Latitude of the location"
}
```

Because this sits in `input_schema`, clients see the limits as part of the schema. A call with a latitude of -120 is rejected by the SDK, and the tool's `call` method never runs.

*Reporting upstream failures is the tool's job.* Valid coordinates do not guarantee that the weather service answers. When a request to it fails, the tutorial's code returns `error_response`:

```ruby
return error_response("Unable to fetch forecast data for this location.") unless forecast_url
```

The client gets a tool result flagged as an error, so the reason for the failure is visible to the model.

*Describing the server needs an explicit choice.* Clients read `capabilities` to find out what is on offer. The gem's default also advertises prompts, resources and logging, so a server with only tools passes `capabilities: { tools: {} }` to `MCP::Server.new`.

*The stdio connection comes from the SDK.* Two lines wrap the `server` object that `MCP::Server.new` returns and open the transport:

```ruby
transport = MCP::Server::Transports::StdioTransport.new(server)
transport.open
```